**Doesn't `/fast` in Claude Code just work with whatever model I'm on? I keep getting odd messages about speed and regions.**

No, fast mode depends on the model and, on Agent Platform, on the region. Match your message to its topic:

- `<model> runs at standard speed · /fast switches to <model>` and `Staying on <model> for fast mode` relate to Opus 5.6 and fast mode. The first says that the named model runs at standard speed and that `/fast` changes to another model.
- `Fast mode needs Vertex region` relates to using fast mode on Agent Platform.

One more fast mode error names a specific model ID and parameter:

```
'claude-opus-4-8' does not support the `speed` parameter
```